**The HIPAA configuration and BAA coverage for Claude Cowork**

The HIPAA configuration on a HIPAA-ready Enterprise plan determines whether the Business Associate Agreement (BAA) covers Claude Cowork. Once the Primary Owner applies it to Claude Code (local mode) and Cowork (local mode), the BAA covers Cowork sessions in Claude Desktop. Until then, Cowork is available but falls outside the BAA. Applying the configuration has a side effect: Cowork in the cloud, which runs tasks on Anthropic's infrastructure, is no longer available.